A market-research agency moves its report-writing agent from hosted Claude Managed Agents to a self-hosted server. Two calls in the client now fail. The call that defines the result a session should deliver returns `400`, and a separate job that sends Dreams requests gets `404`.

Both calls use hosted features that a self-hosted Claude Managed Agents server doesn't have, and each has its own remedy.

The first call defines a session outcome. Defining one on a self-hosted server returns a `400` error, so the developer describes the task in a `user.message` event, for example by writing out the report's topic and required sections as message text.

The second involves Dreams, whose requests return a `404` error on a self-hosted server. The developer removes those calls from the client.